Starting a memo in response to an emailed brief does not require restating the sender's request. The email thread is loaded in the Word sidebar and the attachment is open when Word launches, which gives Claude the request up front. This Outlook-to-Word move belongs to Claude in Microsoft 365, and it begins by asking Claude in Outlook to open the brief in Word and start the memo from a template.